**Is Claude Platform on AWS just another name for Claude in Amazon Bedrock?**

*I keep seeing both names and figured it was a rebrand. We'd like to be billed through AWS Marketplace, if that makes a difference to the answer.*

They are two separate offerings, and the operator is different. Claude Platform on AWS is run by Anthropic and billed through AWS Marketplace. Claude in Amazon Bedrock serves the Messages API on the `bedrock-mantle` endpoint, and it runs on AWS-managed infrastructure where Anthropic personnel have no access to inference.

Given that you want AWS Marketplace billing, Claude Platform on AWS is the Anthropic-operated option to look at. If you would instead have AWS manage the infrastructure, Claude in Amazon Bedrock on `bedrock-mantle` is the one that fits.